Why might one response in a tool loop open with reasoning while another goes straight to a note or a tool call? When `claude-opus-5-6` runs on the Claude API with `"type": "adaptive"` in the `thinking` parameter, it may skip reasoning if what to do next is obvious. A response without reasoning is therefore an expected case. If reasoning does appear, it precedes all other content in that response. The content block that carries it is the thinking block, and the mode behind this behavior is adaptive thinking.